# Build or adopt: a hand-written HTTP client versus the SDK thread helper

Message threads are a beta feature of the Messages API on the Claude API, Claude Platform on AWS, Claude Models on Google Cloud (Anthropic managed) and Microsoft Foundry, for models such as `claude-opus-5-5`. A first request creates the thread, and later requests continue it:

```json
"thread": {"type": "create"}
"thread": {"type": "continue", "previous_message_id": "<previous id>"}
```

| Job | Raw HTTP client | SDK thread helper |
| --- | --- | --- |
| Beta header `message-threads-2026-08-12` | You add it | Added to every request that uses the thread |
| Create, then continue with only new messages and no `system` or `tools` | You track each response `id` | Automatic |
| Continue request returns `thread_not_found` | You resend everything in a create request | Replays the full conversation once in a new create request |

The helper replays in the same way after `thread_already_continued` and `thread_continue_in_flight`.

Know what a resend contains. Whenever earlier turns go out again, as in a replay or the first turn of a fork (a copied thread), the helper omits their `cache_control` breakpoints. The newest messages, `system`, `tools` and the top-level `cache_control` are untouched. With async tools, a replay includes a `tool_result` block with `status: "running"`, and a later block for such a call, exactly as you sent them.

Adopting the helper still leaves work in your code:

- moving a conversation to a fallback model
- retrying a dropped stream
- sending only a compaction summary
- handling `thread_fingerprint_mismatch` and `thread_unsupported_request`
- resending messages after a call fails before a response starts